**Checking that each prompt change actually helped**

To know whether an edit made a prompt better, evaluate the prompt again after applying a technique and verify that performance went up. That pair of actions, applying a technique and then re-evaluating, is the part you repeat. It comes after three earlier steps: setting a goal, writing an initial prompt and evaluating it. Together the five make up the iterative prompt engineering cycle in the Claude Academy course "Claude with Amazon Bedrock".